**Managed subagents in Claude Code**

Managed subagents are Claude Code subagent definitions that organization administrators deploy. A subagent is a specialized AI assistant that handles one type of task in its own context window. To deploy one, an administrator puts markdown files in `.claude/agents/` inside the managed settings directory. The frontmatter format is the same one used for project subagents (`.claude/agents/` in a project) and user subagents (`~/.claude/agents/`). When names collide, the managed definition takes precedence over a project or user subagent with that name.